A `read_only` memory store's local copy is not automatically repaired in a self-hosted Claude Managed Agents sandbox (beta). If a file in it is changed, later tool calls read the changed file for as long as the worker serves the session, and the worker doesn't restore it on its own. Should that file get a new version in the store during this time, the worker's next sync overwrites the local file with that version.